Twenty-nine days is the longest that the inputs and outputs of a Claude batch are stored, and the clock starts when the batch is created. A batch that takes many hours to finish has therefore used part of its window before its results are ready, and once the 29 days have passed the results can no longer be downloaded. This retention period belongs to the Message Batches API, which handles Messages requests asynchronously.